**Can someone show a full Python request that turns on an MCP server after the first user message?**

Here is one for the Claude Messages API with `claude-opus-5-6`. Adding an MCP connector server mid-conversation is in beta, so call `client.beta.messages.create` with both beta headers. An ordinary tool, `get_weather`, stays in `tools`, and the system message with the `tool_addition` block follows the user turn.

```python
client = anthropic.Anthropic()

response = client.beta.messages.create(
    model="claude-opus-5-6",
    max_tokens=1024,
    betas=["inline-tools-2026-09-15", "mcp-client-2026-09-15"],
    mcp_servers=[
        {
            "type": "url",
            "url": "https://mcp.example.com/calendar",
            "name": "calendar",
            "authorization_token": "YOUR_TOKEN",
        },
    ],
    tools=[
        {
            "name": "get_weather",
            "description": "Get the current weather for a location.",
            "input_schema": {
                "type": "object",
                "properties": {
                    "location": {"type": "string", "description": "City name"},
                },
                "required": ["location"],
            },
        },
    ],
    messages=[
        {"role": "user", "content": "What is on my calendar tomorrow?"},
        {
            "role": "system",
            "content": [
                {
                    "type": "tool_addition",
                    "tool": {
                        "type": "tool_definition",
                        "definition": {
                            "type": "mcp_toolset",
                            "mcp_server_name": "calendar",
                        },
                    },
                },
            ],
        },
    ],
)
```

The URL and token appear only in `mcp_servers`, while the block just names `calendar`.